The interpreter version decides how a result handler for the Claude API's Message Batches API (asynchronous Messages API processing) branches. Before Python 3.10, an `if/elif` chain like the one below does the job with the Anthropic Python SDK, taking the first text block of a successful message. From 3.10 onward, the same logic can be written as `match result.result.type:` with `case "succeeded":`.

```python
if result.result.type == "succeeded":
    msg = result.result.message
    text = next((b.text for b in msg.content if b.type == "text"), "")
elif result.result.type == "expired":
    print(f"[{result.custom_id}] Expired - resubmit")
```